**I attached a service account to the wrong Anthropic workspace in Terraform. If I edit the workspace ID on my `anthropic_workspace_service_account` block, Terraform will just update it in place, right?**

No. In the Anthropic Terraform provider, which is in public beta, `workspace_id` on the `anthropic_workspace_service_account` resource cannot be updated in place. Changing it replaces the resource: Terraform destroys the existing workspace membership and creates a new one. The same rule covers `service_account_id`, so pointing the block at a different service account also destroys and re-creates the resource. Those are two of the resource's three required arguments; the third is `workspace_role`. Expect a replacement whenever you change which workspace or which service account the membership refers to.